`gh pr checks <n> --repo <repo> --required` is the GitHub CLI command that the project-artifact skill (anthropics/claude-plugins-official) treats as a pull request's gating CI state, where `<n>` is the PR number. Claude runs it for each open PR worth a row on the project's status page. Failures from advisory bots are not counted as blockers, and the skill says to mention them only when they need an action.